`npm run update-agent` is the command to run after changing `setup/agent-config.ts` in the Chat SDK × Claude Managed Agents quickstart:

```bash
npm run update-agent
```

It pushes the new name, model and system prompt onto the existing agent as a new version, through `agents.update`. Sessions that are already running keep their pinned version, while new chats use the latest. `npm run setup` should never be re-run for this purpose, as it would create a duplicate agent.